# Questions and answers: rolling out a change with `/change-request`

These answers describe the change-request skill in the Operations plugin of Anthropic's `anthropics/knowledge-work-plugins` repository, which drafts change management requests.

**What happens during the rollout itself?**
The Execute stage of the skill's framework has four activities: announcing the change and explaining the "why", training and supporting people, monitoring adoption, and addressing resistance.

**What comes after the rollout?**
The Sustain stage follows. It involves measuring adoption and effectiveness, reinforcing new behaviors, addressing lingering issues and documenting lessons learned.

**How should the announcement be framed?**
According to the skill's communication principles, the why is explained before the what. The message should also acknowledge what people are losing, not just what they are gaining.

**Is a single message enough?**
The principles say to communicate early and often and to use multiple channels. They also call for a clear path through which people can raise questions and concerns.

**Can the skill help send updates?**
It can if a chat tool is connected. In that case it drafts stakeholder notifications for the communication plan and posts change updates to the relevant team channels.

**What do other connected tools add?**
A project tracker lets the skill link related implementation tasks and dependencies and follow the change's progress against milestones. An ITSM (IT service management) tool lets it create the change request ticket automatically and pull the change advisory board's schedule and approval workflows.